Reaching a target allocation to private capital, and staying there, depends on the fund commitments that an investor makes going forward. Planning those commitments is called commitment pacing. The Chronograph LP plugin in the Claude marketplace handles it by combining a cashflow-projection model with Chronograph portfolio data, through the component called `chronograph-commitment-pacing-planner`.